In the Code tab of a third-party (3P) Claude Desktop deployment, the side chat, Terminal and Browser panes gained a way to be minimized on 2026-11-12, when v5.11492.0 gave them a Minimize button, which appears on the Browser pane only if `builtinBrowserEnabled` is on. That version also began showing a diagram for a code block marked `mermaid` in a reply or a Markdown file preview. This Mermaid support covered Chat and Cowork as well as the Code tab.